A robotics founder named Tobias watches his software team move quickly with AI coding tools while his circuit boards take far longer. He wonders whether anyone has brought the same methods to hardware. Diode Computers is a company built on that idea: it designs and manufactures custom circuit boards with AI. As Anthropic described it in a December 12, 2025 article written with Diode staff, Diode's toolchain turns circuit board design into a software problem. Software engineers can be more efficient with tools like Claude Code, and Diode applies the same techniques to electrical engineering. The purpose is to help electrical engineers design boards that are ready to fab, meaning ready for fabrication, in hours.